**Weighing a move from Claude Opus 4.7 to Claude Opus 4.8, and prompt caching is what keeps our costs manageable. Did anything about caching change?**

Two things changed with the Claude Opus 4.8 release on May 28, 2026.

The first was the threshold. The minimum cacheable prompt length on Claude Opus 4.8 was 1,024 tokens, lower than the minimum on Claude Opus 4.7, so shorter prompts qualified for caching.

The second concerned long-running sessions. Claude Opus 4.8 accepted mid-conversation system messages, meaning `role: "system"` entries sent in the `messages` array after a user turn. When instructions changed partway through a session, sending them this way preserved prompt cache hits. These messages required no beta header, though they were subject to placement rules.